Copy out whatever you need from `/workspace` before enabling the egress gateway, `cma-egress`, in a self-hosted Claude Managed Agents Kubernetes environment that has run sessions. Older sandboxes can't start their workers after the change, so all must go, and that erases the files of every session for good, even completed ones. In namespace `cma`, delete all `sandboxwarmpools` and `sandboxclaims`, plus `sandboxes` on Google Kubernetes Engine, and poll `kubectl -n cma get sandboxes,pods,pvc` until it's empty. Before those deletions, set zero replicas on the deployment that the later sandbox-side `helm upgrade` starts again, `cma-dispatcher`.